**Plan-usage reads and hosted sessions in Claude Code 2.1.275**

Plan-usage reads became shared in Claude Code 2.1.275. Editor windows and non-interactive sessions on one machine now share a read made in the last minute, instead of each calling the usage endpoint. Hosted sessions changed in the same version: an unanswered permission prompt stays up after a container restart, where previously the session asked again.